The owner of a two-person architecture studio sees the same store twice on the same day in his QuickBooks export and wonders whether he paid twice. The gotchas reference of the month-end-prep skill, part of Anthropic's small-business plugin, describes this case. A single purchase split across multiple general ledger (GL) categories appears as multiple rows with the same vendor and date but different amounts.

Its example is Office Depot USD 47.50 and Office Depot USD 62.50, both on March 12. The two rows share one `TxnID`, the QuickBooks transaction id, because they are splits of a USD 110 purchase across "Office Supplies" and "Equipment." Splits of the same transaction are never duplicates, and the reference warns that flagging them sends the owner on a wild goose chase. He can settle his question by checking whether his two rows carry the same `TxnID`.